Claude can't generate embeddings directly. An embedding is a list of numbers representing the meaning of some text, and semantic search depends on having one for the question and for each document chunk. A RAG (retrieval-augmented generation) system built with Claude therefore needs a separate, specialized embedding model to produce them. The Claude Academy course on Claude with Google Cloud's Vertex AI uses `text-embedding-005` for this role.